Three .NET teams at a logistics software company want Zoom video in their products. One maintains an old forms-based dispatch console, another is designing a fresh desktop interface, and the third hopes to ship beyond Windows. Their architect needs a recommendation for each.

The decision matrix of the UI Integration Guide for Zoom Video SDK Windows, in the Zoom plugin of Anthropic's knowledge-work-plugins repository, covers all three. For an existing WinForms app it recommends WinForms plus C++/CLI, described as a natural integration. For a modern .NET UI it recommends WPF plus C++/CLI, because WPF offers XAML and data binding. C++/CLI here means a wrapper that lets C# code call the native C++ SDK, and both options require it. For cross-platform .NET the guide says only to consider Avalonia, which is WPF-like but cross-platform.